During an incident review, a platform team lead has to answer one question about a trace export that was switched off overnight: did someone on the team turn it off, or did Anthropic's side do it?

The team's export is an `anthropic_beta_telemetry_destination` resource in the Anthropic Terraform provider (public beta). That resource represents an OpenTelemetry destination, meaning an OTLP/HTTP endpoint where workspace spans are delivered. Under its `state` attribute, `disabled` contains `reason`, so the full path is `state.disabled.reason`. This attribute tells whether a caller or the API disabled the destination. When the API was responsible, it also tells why.

Because `state.disabled.reason` is read-only, the lead can inspect it but cannot set it in the configuration. Turning the destination back on after the API disables it is done in the Console or with the API.